**Return types of `screenshot`, `zoom` and `cursor_position`**

`screenshot` and `zoom` share a return type in the beta computer toolset of the Claude Python and TypeScript SDKs: each gives back a `BetaScreenshotResult`, delivered to Claude as one image block. `cursor_position` has its own type, `BetaComputerCursorPositionResult`, which reaches Claude as text in the form `X={x},Y={y}`. In this TypeScript driver method, `this.display` is your own desktop wrapper.

```typescript
protected override async cursor_position(
  ctx: BetaToolsetCallContext,
  input: BetaComputerCursorPositionInput
): Promise<BetaComputerCursorPositionResult> {
  const { x, y } = await this.display.cursor();
  return { x, y }; // { x: 640, y: 360 } is read as X=640,Y=360
}
```